**Q: I've been a general counsel for years and I'm wary of lawyer rankings. My understanding is that TopCounsel by The L Suite weighs more than just member opinion. True?**

That is correct, by The L Suite's account. It says the ranking algorithm behind TopCounsel, its Claude marketplace plugin for finding outside counsel, is proprietary and is driven by five kinds of input:

- overall aggregated sentiment of members of The L Suite, a community of in-house counsel
- the speaking engagements and content of each outside counsel
- evidence of expertise provided by outside counsel
- interviews with outside counsel
- other internal datasets

Member sentiment is therefore one input among several, and some of the material comes from the ranked lawyers themselves.